The tide lookup function in Gareth's sailing club app fails now and then. Gareth built the app in Python with Claude on Google Cloud's Vertex AI, and he has been wondering how to tell Claude that a function it asked for crashed rather than returned data. His stopgap is to write "FAILED" in capitals at the front of the output.

Claude's tool use workflow has a field for this. The tool result block, which returns a function's outcome to Claude, includes `is_error`. It is set to true if an error occurred while the tool function was executing, and to false when the function ran without error. A successful run looks like this:

```python
{
    "type": "tool_result",
    "tool_use_id": response.content[1].id,
    "content": result,
    "is_error": False
}
```

When the tide lookup fails, Gareth sends the block with `"is_error": True`.